A technology reporter is writing about how people package expertise for AI agents, and her editor asks what has changed since the early days.

Anthropic's article "Building agents with Agent Skills" names three trends it observed as adoption of Agent Skills grew. (A skill is a folder of instructions, scripts and resources that an agent loads on demand.) Skills were getting more complex. They worked alongside MCP, whose servers connect agents to external tools and data. And non-developers were building them.

On complexity, Anthropic draws a before-and-after contrast. Early skills were simple documentation references. Later ones became sophisticated multi-step workflows that coordinate data retrieval, complex calculations and formatted output across multiple tools. Anthropic says these trends shape how it thinks about skill design and the tooling it is building to support skill developers.